**Q: If I want a spreadsheet of current holdings that lines up with what I see on the Assets screen in TRES Finance, Asset Balances is the one, yes?**

Yes. The TRES Finance report catalog, part of the `tres-report-advisor` skill in the TRES Finance plugin for Claude Code, describes Asset Balances as the source of truth for current balances and says that it matches the Assets UI. Its API type is `RAW_BALANCES`, and it is in the Balance Reports category. The export has six tabs: By Asset, By Wallet, By Platform, By Position, Cost Basis and raw_data. Five of them are pivot tabs that slice the balances from different angles.